Getting `data.csv` from your working directory to the mount path `/data.csv` in a Claude Managed Agents (beta) session takes two calls in a fixed order, because the second needs an ID produced by the first. Open a read stream on the local file and send it with `client.beta.files.upload`. Then create the session with a file entry in `resources` that pairs the returned ID with the path. A TypeScript SDK example:

```typescript
import fs from "fs";

const file = await client.beta.files.upload({ file: fs.createReadStream("data.csv") });

const session = await client.beta.sessions.create({
  agent: agent.id,
  environment_id: environment.id,
  async_tools: { type: "enabled" },
  resources: [{ type: "file", file_id: file.id, mount_path: "/data.csv" }],
});
```